Pinning one signing key will not hold up for Claude Tag's Federated agent access, because the keys behind its identity tokens rotate. AWS and Google Cloud keep their own key caches, so the work falls on verifiers an organization runs itself. Such a verifier, when a token points to a key it doesn't know, downloads the JSON Web Key Set again and only then decides whether to reject, which is the default in most JWKS libraries. The pointer used for this key selection is the token's `kid` header.